Amara, an analyst on a company-managed Windows laptop, has told Claude Code where bash lives. She has confirmed that the path is right, that the file is there, and that it is named `bash.exe`. Claude Code still doesn't use it.

When `CLAUDE_CODE_GIT_BASH_PATH` points to an existing file with an accepted name (`bash.exe`, `sh.exe`, `bash`, or `sh`) and nothing changes, endpoint security software may be interfering. Examples include AppLocker, Group Policy software restriction policies, and EDR agents.

The next step belongs to her IT team. Amara asks them to allowlist `claude.exe` in the endpoint protection policy, along with the processes it spawns, including `cmd.exe` and `bash.exe`. She was right to check the file name first, because a name like `git-bash.exe` makes Claude Code ignore the variable no matter what security software is present.